**Finding the credential calls in the Managed Agents SDKs**

Credentials in Claude Managed Agents (beta) are reached by way of vaults, one level down from the vault methods. They can be created, retrieved, updated, listed, deleted and archived, just as vaults can, and they have one additional method for MCP OAuth validation. That extra call is `mcp_oauth_validate` in Python and TypeScript and `McpOauthValidate` in Go. The full path to the resource is `client.beta.vaults.credentials`, or `client.Beta.Vaults.Credentials` in Go.

```
client.beta.vaults.credentials.mcp_oauth_validate    # Python / TypeScript
client.Beta.Vaults.Credentials.McpOauthValidate      # Go
```